Deel's plugin in the Claude marketplace includes four calculation tools:

- `calculate_employment_cost`
- `calculate_employment_cost_for_multiple_countries`
- `calculate_eor_versus_entity_hiring_costs`
- `calculate_take_home_pay`

The names point to three calculations about the cost of employing or hiring people and one about take-home pay. In the third name, EOR is short for employer of record. The plugin connects Claude to a user's Deel account, and its listing names payroll calculations among the things that users can run in natural language.